**Decision guide: accounts, sign-out and config in Claude Code 2.1.348**

Several changes in Claude Code 2.1.348 depend on how you're signed in or where your credentials and config live. Find the case that matches yours.

**Your chat belongs to a Claude plan, and it is about to continue on a Console API key.** VS Code and `claude -p` both stop before that happens.
- In VS Code, use `/fork`.
- With `claude -p`, pass `--fork-session` or `--allow-account-switch`.

**You want to sign out inside a container that mounts `.credentials.json`.** Be aware that the effect reaches beyond the container. The host is signed out too, and its saved plugin secrets are erased.

**You sign out in VS Code while chats are open.** Remote Control turns off in those chats. After you sign in again, `/remote-control` switches it back on.

**You export OpenTelemetry data while signed in to Claude.** The cost, token and API request data now carries the names of third-party plugins and their skills. Leave things as they are if you want those names. Set `OTEL_LOG_TOOL_DETAILS=0` if you don't.

**Your `claude -p` runs may meet a damaged `~/.claude.json`.** The run exits unless `CLAUDE_CODE_RESTORE_CONFIG_FROM_BACKUP` is set. With that setting in place, Claude Code restores the file from its newest good backup and the run does not exit.